Can you trace what an agent wrote to its persistent notes and recover an earlier state? In Claude Managed Agents you can, for anything the agent writes to a memory store (beta). An audit trail and point-in-time recovery are both available because no change to a stored document goes unrecorded. Every change creates a record that can't be altered afterwards, and that record is the memory version.